**Migration note: from Messages API task budgets to Managed Agents session budgets**

Moving an agent from the Messages API to Claude Managed Agents changes what the word "budget" means. A Messages API task budget is counted in tokens, is advisory, and is something the model uses to regulate itself inside one agentic loop. A session budget is counted in US dollars written as cents, covers a single session, and is a hard cap that the platform enforces. Session budgets are not available on the Messages API, so code that stays there keeps using task budgets.

**Restate the limit in money.** A token count is not a session budget. Choose a dollar figure and write it as cents in a string. In Python, this caps a session at $3:

```python
session = client.beta.sessions.create(
    agent=agent.id,
    environment_id=environment.id,
    budget={
        "type": "limit",
        "max_list_cost": {"amount": "300", "currency": "USD"},
    },
)
```

**Decide at creation.** A session created without a budget cannot receive one later, and the attempt returns a 400. The same status comes back when a budget is re-added after removal.

**Adjust from measured spend.** An existing cap can move up or down, but a value at or below the session's consumed list cost (its consumption priced at public list rates) is rejected with a 400. Read `usage.list_cost` and set the new amount a cent or more above it, since the reported figure is rounded.

**Account for beta status.** Session budgets are in beta for all models and require the `managed-agents-2026-04-01` beta header. Managed Agents offers them on three platforms: the Claude API, Claude Platform on AWS, and Claude Models on Google Cloud (Anthropic managed).